`agent_name` and `from_agent_name` are the fields that identify advisor activity in a Claude Managed Agents (beta) event stream. During a consultation of the advisor model, thread lifecycle events such as `session.thread_created` carry `anthropic.advisor` in `agent_name`. The `agent.thread_message_received` event that delivers the advice to the primary thread carries the same value in `from_agent_name`. No `agent.tool_use` event and no `agent.thread_message_sent` event is emitted for the consultation.